The SDK and the `ant` CLI both handle the Claude Managed Agents beta header on your behalf. Requests to Managed Agents endpoints need that header while the product is in beta, and these two tools attach `managed-agents-2026-04-01` automatically. Manual work is left only for raw HTTP requests, which send the line below unless the page for the feature being called says otherwise:

```http
anthropic-beta: managed-agents-2026-04-01
```